**Our logs already show how many seconds one change would save on our Claude API calls. That settles it without an eval run, right?**

Logs settle only the seconds. A measured latency search does ask you to size each individual change by the cheapest route that can see it, so a log estimate or a timing on one request is a legitimate first measurement. Neither says anything about quality, though. A change measured that way still has to meet the quality eval once. That happens either inside a combination (a set of changes switched on together) or in the later step where each kept change is removed once. Log-sized changes aren't crossed into combinations, so yours meets the eval in that later step, which also adds once each change left out of the combinations.